Which knob should a developer reach for first? One building a tenant-support assistant for a property manager wants good answers about lease terms and repairs, a tolerable wait and a predictable bill, and has been rewriting the prompt to chase all three.

On Claude Fable 5, the primary control for that balance is effort, the setting that trades intelligence against latency and cost. The recommended default for most tasks is `high`, so the assistant starts there. From that baseline the developer moves in either direction: `xhigh` for the most capability-sensitive workloads, and `medium` or `low` for routine work. If replies at `high` are complete but take longer than necessary, reducing effort is the adjustment to make.